**When I read an agent's execution principal back from a Managed Agents response, what types should my code handle?**

Handle two. The beta Claude Managed Agents API returns the execution principal for an agent's runs as `BetaManagedAgentsExecutionIdentity`, a union whose value is either a `BetaManagedAgentsAWSRoleExecutionIdentity` or a `BetaManagedAgentsServiceAccountExecutionIdentity`. This is the form that appears in API responses. The matching parameter type carries a `Params` suffix, `BetaManagedAgentsExecutionIdentityParams`, and covers the same two kinds of principal, `aws_role` and `service_account`, with `service_account` as the default.